**Two opening questions for a team hosting its own agents**

A contractor joins a company that makes warehouse inventory software and is asked to sort out failures in agents that run on the company's own servers. She needs to know how access works and what to check first.

The product is self-hosted Claude Managed Agents, and access is requested through the Anthropic account team. Someone who belongs to a Claude Console organization that already has access signs in to the Claude Console and switches to that organization.

Troubleshooting opens with the version: confirm that the deployment runs the latest release. The exception is a deployment that is partway through an upgrade or a rollback. There, skip the version check and read the migration log (the schema change before startup) and the server log.